An organization that wants a message, such as a pointer to its code guidelines, to greet people when Claude Code starts can list the text as strings in the `companyAnnouncements` array. Nothing is displayed until the key is set, and every settings file type accepts it. Listing more than one message adds variety: from a user's second launch onward, the entry can differ each time and is chosen at random.

```json
{"companyAnnouncements": ["Welcome to Acme Corp! Review our code guidelines at docs.example.com"]}
```